**Questions and answers about the Intuition Pumps skill**

*What is it?*
Intuition Pumps for Scientific Problem Ideation is a skill file in Anthropic's bio-research plugin. It gives scientists systematic prompts, called intuition pumps, for generating research ideas, and it identifies common ideation traps.

*Whose framework does it follow?*
The skill credits Michael A. Fischbach and Christopher T. Walsh, who developed the problem choice framework on which it is based. Their description appears in "Problem choice and decision trees in science and engineering" (Cell, 2024).

*Why devote a skill to choosing a problem?*
The skill's key message is that "spending extra time on problem choice is the highest-leverage activity in science." It goes on to claim, "A well-chosen problem executed reasonably well will have more impact than a mediocre problem executed brilliantly."

*Which principles does it ask Claude and the user to keep in mind?*
There are seven, listed in this order: Reversal of Polarity, Comparison Shopping, Fix One Parameter at a Time, Think in Ensembles, Balance Logic and Technology, Systematic Over One-Off, and Dynamic Over Static.

*How does a session begin?*
Once the user is ready, the skill instructs Claude to guide them through the Phase 1 questions, which open the systematic ideation process. Phase 1 is titled Initial Discovery Questions and is allotted 5-10 minutes.